Every Monday, a microbiologist named Hana scans journal alerts by hand, and every time she opens Claude she retypes a paragraph describing her project. When a new model appears, she has no idea whether to care. Taking AI Fluency for Scientists (beta) on Claude Academy leaves her with three things she builds herself, one for each of these chores. The first is a workspace where Claude already knows her research, so she stops explaining it. The second is an agent that finds new papers in her field and reports to her every week. The third is a benchmark of five tasks that shows whether a new model is better at her work.